Two questions come before any change to the credential of a Claude Enterprise MCP tunnel. First, did the token leak? If so, follow the leaked-credential response, whether or not the tunnel is a research preview one. Second, does the tunnel's page in claude.ai carry a **Beta** badge, say **Beta token**, or omit **Connect tokens**? Any of those marks a research preview tunnel, and you read about upgrading from research preview before continuing. With neither condition present, use the regular procedure for replacing a connect token.